Room for interpretation is the reason a design philosophy, the written aesthetic movement behind an artwork, should be kept concise. The Claude that comes next and expresses it visually needs space to make its own interpretive choices, also at an extremely high level of craftsmanship, though the aesthetic direction must still be specific. Anthropic's canvas-design skill in the anthropics/skills GitHub repository calls this guideline "Leave creative space".